Thinking type `"enabled"`, which selects the deprecated extended thinking setting, works on a limited group of Claude models. Claude Mythos Preview, Claude Opus 4.6, Claude Sonnet 4.6, Claude Opus 4.5, and Claude Haiku 4.5 accept it. For Claude Sonnet 4.5, Claude Opus 4.1, Claude Opus 4, and Claude Sonnet 4, it is the only kind of thinking, on the platforms that still serve them. The remaining models in Claude Platform's table of thinking types by model respond to `"enabled"` with a 400 error.